**`created_at` and `updated_at` on a local session**

`created_at` is the UTC timestamp of the earliest retained Claude API call in a local session, and `updated_at` is the UTC timestamp of its last call. Local sessions are the sessions on users' machines that the Compliance API exposes to Claude Enterprise organizations. As older calls pass the retention period, `created_at` advances. Once all calls have aged out, the session is not returned, and `updated_at` is unaffected until then. Because `created_at` can shift between runs, deduplicate on `id` when re-walking the list.